**The `messages` list after a tool call**

`messages` holds the conversation that a Claude API agent loop sends on every iteration. After your code runs the tools Claude requested, two entries are appended before the next call. The first is Claude's reply, with the role `assistant` and `response.content` as its content. The second has the role `user` and contains the list of all `tool_result` blocks, each holding one tool's output. In Python, where `tool_results` is that list:

```python
messages.append({"role": "assistant", "content": response.content})
messages.append({"role": "user", "content": tool_results})
```

The loop then calls the API again so that Claude can answer.